`/mnt/session/outputs/` is where the lead agent writes the final table in a document pipeline built as a Claude Managed Agents (beta) multiagent session. The pipeline reuses the lead-plus-specialists shape with a different specialist at each stage. A fast document extractor, for example on Claude Haiku 5.5, writes one JSON file per input document. A verifier checks each file against its source. The lead applies the corrections and produces the table. Each task must state its input and output paths, since threads share the container's filesystem and not their conversations.